**In a multi-agent setup on self-hosted Claude Managed Agents, does pausing a subagent freeze its coordinator too?**

It doesn't. A coordinator is an agent that lists another agent as a subagent, and its session isn't paused when the subagent is. The coordinator's sandbox can keep its access, and the subagent's calls can start or finish even when the subagent shows `paused`.

Pause each coordinator separately. Find them by looking for sessions that have your agent in `agent.multiagent` (`Agent.Multiagent` in the C# and Go SDKs). Listing the subagent's sessions won't reveal them, because that list leaves out the sessions of coordinators that use the agent as a subagent.